**From project to failing test in TestDino**

To move from a general question about test results to one failing test, Claude is given an order of TestDino tools to prefer. An unknown `projectId` is handled first with `health`. Next, `list_testruns` locates the relevant run, and `get_run_details` covers that single run. Deeper failure analysis follows through `list_testcase` or `get_testcase_details`. Last comes `debug_testcase`, used when the user wants historical debugging context for a failing test. This five-step order is the preferred flow of the `testdino-runs` skill in the TestDino plugin, found in anthropics/claude-plugins-community.